Dmitri has inherited a colleague's fork of the email-agent demo (anthropics/claude-agent-sdk-demos) and has two bugs to chase. A newly added data definition isn't being picked up, and a widget that should appear after an action doesn't. He needs to know which backend piece to read for each one.

In the demo's UI State and Components System, two managers sit below the WebSocketHandler. The UIStateManager handles template discovery, hot reload and database operations. The ComponentManager handles component instance management.

For the first bug, Dmitri reads the UIStateManager, since discovering UI state templates (the files in `agent/custom_scripts/ui-states/` that define a state's data structure) is its job. For the second, he looks at the ComponentManager. An instance is what an action asks for when it returns an entry with `instanceId`, `componentId` and `stateId` in its `components` array.